The tool list of the Monte Carlo MCP (Model Context Protocol) server, a data & AI observability integration in the Claude marketplace, ends with four entries beyond its alert, lineage, monitor and use-case tools:

```
testConnection
getDomains
getUser
getCurrentTime
```

By their names, these test the connection and get domains, the user and the current time.